# Message lookup: EFS customer-owned storage setup on Amazon S3

These entries cover messages seen while connecting a bucket for Enterprise Frontier Safeguards (EFS, in beta) through the Claude Console's **Connect storage** dialog, which provides the setup file, the command, and **Test setup**.

### An error about `Fn::Select`

A CloudFormation deploy that halts at once with this error has a stack name that doesn't match `RoleDigest`. No change was made. Run the dialog's command unedited, unless you were updating a stack with another name. In that case, leave the stack alone and contact your Anthropic account team.

### Anthropic couldn't run the test

Wait a few minutes and test again. Report it to your account team if it persists.

### "Anthropic could not assume the verify role"

These checks apply when the roles don't have fixed names such as `anthropic-efs-ingest`, or when the bucket has passed before.

1. Confirm that the AWS setup completed with the dialog's file or values, and that the AWS account ID and region you entered are where you deployed. To change either one, delete the storage destination (the bucket's Console entry) and connect a new one.
2. If the file came from anywhere else, its roles can have names that the test can't find. Delete the destination, and connect another with a new bucket name and the dialog's file.
3. Confirm that the command ran exactly as shown, since the external ID and role names depend on it. For an altered organization ID, rerun it, and follow Terraform's message if it stops. For CloudFormation with an altered `RoleDigest`, or an altered organization ID plus a different stack name, check **Created time** (**Stack info** tab) and `BucketName` (**Outputs** tab) on the stack that deployed successfully.